**Custom connector install link**

A custom connector install link prefills Claude's **Add custom connector** dialog for an MCP server that isn't in Anthropic's directory. Its form is:

```text
https://claude.ai/customize/connectors?modal=add-custom-connector&connectorName=NAME&connectorUrl=ENCODED_URL
```

The link takes three query parameters. `modal` must be `add-custom-connector`. `connectorName` is the display name shown to the user. `connectorUrl` is the MCP server URL, percent-encoded, so `https://mcp.example.com/` becomes `https%3A%2F%2Fmcp.example.com%2F`.